After extending Claude to the company's email, a help desk lead at an engineering consultancy gets the same report from every tester: the panel connects, and then each message fails.

One documented cause is the model version. On a third-party platform, Claude for Outlook supports only Claude Opus 4.7 and later and Claude Sonnet 5 and later. With only older models enabled, the add-in connects and then fails on every message. The `/claude-for-msft-365-install:setup` wizard, which configures the Claude Office add-in to call an organization's own cloud, tells Claude to confirm one of those models in Step 6.

The wizard asks early whether the admin is deploying Excel/Word/PowerPoint, Outlook, or both, because Outlook uses a separate manifest and has extra prerequisites. Besides a newer model, Outlook requires Microsoft Graph admin consent.